# Design note: exit paths for a Claude Tag Terraform module

A Terraform module that wraps the Claude Tag resources (beta API, Claude Enterprise organizations only) needs a plan for how each resource leaves or changes its target.

**Workspaces and Bundle targets.** Destroying `anthropic_beta_claude_tag_slack_workspace` ends Terraform's management and nothing more; the Slack workspace retains its settings. Destroying `anthropic_beta_claude_tag_bundle_target`, which attaches a Bundle to a channel or workspace, has a real effect: the Bundle is detached.

**Handing resources off.** When a channel or Bundle target should outlive the module, the exit is a `removed` block. Running `terraform state rm` also works, provided it happens before the resource block is deleted.

**Moving to another Slack channel.** The module should expose `slack`, `deletion_protection` and `enabled` as separate inputs, because replacing a channel is a sequence of three applies:

1. Set `deletion_protection = false`, adding `enabled = false` when Claude is on in the old channel.
2. Put the new channel's IDs in `slack`.
3. Return to `deletion_protection = true`, with the `enabled` value that suits the new channel.

If step 1 disabled Claude, it stays off in the new channel after step 2 until step 3 is applied.

**Restricted compliance configurations.** The module shouldn't disable Claude unconditionally before every removal. Where a restricted compliance configuration such as zero data retention is in force, the API removes a channel even with Claude on, and `enabled` shouldn't be changed first. The same configuration makes the API refuse channel setup, Bundle attachment and every setting change.